Plugin authors sometimes need to store their own values, such as a catalog ID, inside a Claude Code plugin manifest (`plugin.json`). The place for that data is `metadata`, an object of any shape that Claude Code never reads. Editor autocomplete while writing the manifest comes from a different key: put a JSON Schema URL in `$schema`, which has no effect when Claude Code loads the plugin.